**The Okta redirect URI for Claude apps gateway**

Claude apps gateway signs Claude Code developers in through OpenID Connect (OIDC), and its AWS example deployment uses an Okta OIDC web application for this. That application must be in place before you start and must be configured with this redirect URI:

```text
https://<gateway-host>/oauth/callback
```

Replace `<gateway-host>` with the gateway's TLS hostname, which is typically an internal DNS name pointing at the internal load balancer.